**Q: I already confirmed I was an adult when I signed up for Claude. Why am I being asked to prove my age now? I thought the signup step settled it for good.**

The confirmation at signup doesn't close the question permanently. Claude, Anthropic's consumer product, is limited to people over 18, and Anthropic asks a user to verify their age whenever it detects signals that the user may be under 18. A request like yours means such signals were picked up on your account. You have to complete the verification before you can continue using Claude. One of Anthropic's third-party providers, Yoti or Persona, handles the check.